**Getting a record of Anthropic's use of a Cloud KMS key**

An organization using customer-managed encryption keys (CMEK) with Claude can have Anthropic's use of its Google Cloud KMS key recorded in Cloud Logging. That record depends on a setting that Google Cloud leaves disabled until someone enables it, so it belongs on the checklist before setup. The setting is Data Access audit logs for Cloud KMS, with Data Read and Data Write both selected.